**"Not installed because the file could not be confirmed" on Windows**

This Claude Science message on Windows describes a partial state: the copy you opened still runs, but it isn't installed on the PC. The Claude Science desktop app has closed, with Claude Science now in Claude, and the app is no longer offered for download. If your IT team distributes the app, ask them why the PC couldn't confirm the file.